In the Marketing plugin of Anthropic's knowledge-work-plugins repository, the email-sequence skill lists seven elements to produce for each email. They are the subject line, preview text, email purpose, body copy, primary call to action (CTA), timing, and segment/condition notes. The email purpose is a single sentence that explains why the email exists and what it moves the recipient toward.